Browser permission prompts in a Claude Code VS Code session appear as a card in the chat panel. How often they appear depends on the permission mode. In Manual and Accept edits modes, a session that connected to the browser at start because Chrome's **Enabled by default** setting is on asks before most browser actions on a site you haven't allowed. In Auto and Bypass permissions modes, Claude Code can run most browser actions without asking you.